In the Zocks Advisor Intelligence plugin for Claude, client-behavioral-profile is the skill that reads a single advisory client or household in two ways. The first is a fast temperature check that says whether the client is cooling, steady or warming. The second is a full behavioral profile, which covers what motivates them among other things. The skill runs only when the Zocks MCP connection is present.